A consultant has a new workstation, a client deadline tomorrow and no idea how long a thorough estimate of a trial's odds will take. He needs to decide how big a job to launch.

The Clinical Trial Forecast skill, from Anthropic's anthropics/life-sciences repository, offers four sizes, set on the `Size` line of the request. Trial cards are the fact cards written for key trials.

| Size | Trial cards | Research questions | Model rounds |
|---|---|---|---|
| `test` | 3 | 2 | 1 |
| `small` (default) | 8 | up to 8 | up to 2 |
| `medium` | 15 | up to 48 | up to 3 |
| `full` | 25 | up to 128 | up to 3 |

The README recommends starting with `test` to check the setup. Larger sizes take longer, and a run can take from about an hour to most of a day. The consultant runs `test` first and picks the next size with that range in mind.